Preparing and running a virtual data room with Claude involves tasks such as building folder structures, inviting users, searching documents, following buyer Q&A and auditing readiness, and the MCP connector for these is Datasite. For stored content that Claude needs to search, open, query, create, update or pull metadata fields from, with existing security and access policies still enforced, the connector is Box. Anthropic's article "Claude for the legal industry" groups the two under deal rooms and transaction documents.